**I make a lot of typos in long prompts. How do I get Claude Code to underline them everywhere, no matter which project I'm in?**

Add `spellcheck` to your user settings file, `~/.claude/settings.json`:

```json
{
  "spellcheck": { "enabled": true }
}
```

Like the rest of your user settings, it applies in every project you open. Claude Code needs aspell, hunspell, or ispell on your `PATH` to do the checking. If managed settings or a `--settings` file also define `spellcheck`, that one is used instead of yours.

When you want spell checking off again, return to the same file and either set `enabled` to `false` or remove the `spellcheck` entry.